**Which shell variables do the Claude apps gateway AWS commands expect?**

Four: `AWS_REGION`, `ACCOUNT_ID`, `VPC_ID`, and `PRIVATE_SUBNETS`. The commands in the AWS walkthrough for Claude apps gateway read them from your shell, so export all of them before running the deployment steps:

```bash
export AWS_REGION=us-east-1   # a US region where Bedrock serves the Claude models you need
export ACCOUNT_ID="$(aws sts get-caller-identity --query Account --output text)"
export VPC_ID=<your-vpc-id>
export PRIVATE_SUBNETS="<subnet-id-a> <subnet-id-b>"
```

`us-east-1` is an example value; choose a US region where Amazon Bedrock serves your Claude models. `ACCOUNT_ID` is filled in by the `aws sts get-caller-identity` call. `PRIVATE_SUBNETS` holds two subnet IDs inside quotes with a space between them, and those should be private subnets in different Availability Zones.